An existing license (through a standards pool, patent marking or an open patent non-assertion commitment) and the assignee's real-world enforcement record are two matters a first-pass patent triage leaves open. Enforceability is another, covering whether the assignee is named, standing issues, inventorship defects and recorded assignments. So are the applicant's statements about a term during prosecution, which may limit the claim, and any Patent Trial and Appeal Board (PTAB) comments on scope or validity after inter partes review (IPR) or reexamination. Those are the example open questions given by `fto-triage`, the freedom-to-operate skill in the ip-legal plugin of Anthropic's claude-for-legal repository.